Some upgrade paths to Claude Fable 5.2 bring no new restrictions on thinking settings or tool choice. Every Messages API request to the model runs with adaptive thinking on, and a `tool_choice` that forces a tool call gets a 400 error, yet both behaviors are nothing new on certain paths. Those paths begin at Claude Opus 5.5, Claude Opus 5.6, Claude Mythos 5.1, or Claude Fable 5.1. Other breaking changes, such as the one for computer use, are separate from these two rules.